Claude Managed Agents, Anthropic's suite of APIs for building and deploying agents, includes long-running sessions and multi-agent orchestration. The sessions operate autonomously for hours, and their progress and outputs persist even through disconnections. With multi-agent orchestration, agents can spin up and direct other agents to parallelize complex work.